**Supplying Google access tokens to Claude Desktop from your own tooling**

Some organizations obtain Google access tokens with tools of their own and want Claude Desktop on 3P to take its credentials from those tools. For Claude Models on Google Cloud (Anthropic managed), meaning the Anthropic-run Claude API with billing through Google Cloud, the answer is an executable on every device whose output is a Google access token. Claude Desktop 19.9903.0 or later is required. The configuration needs the executable's location as an absolute path, and **Credential kind** must be set to **Helper script**, which gives the method its name.